Registry packages are the only place from which plugin dependencies get installed, and an npm source pointing at a folder or a git repository is turned away. Both rules govern how plugins are installed in Anthropic's terminal coding tool. They arrived together as a change to plugin installs in Claude Code 2.1.286.